**I assume I have to sign up for an account before Email Template Design – Automations.app lets me export anything?**

No. The Claude marketplace listing for Email Template Design – Automations.app states: "No account is required to create or export HTML." That statement covers two actions, making the HTML for an email template and exporting it. The plugin, which builds reusable, responsive HTML email templates, includes 13 skills in total. According to the listing, those 13 cover template design, accessibility, QA (quality assurance) and export. Examples include `accessible-email-template` for accessibility work and `email-template-export` for packaging a template.